**What `SetExtraFields` is for**

*Spotted a `SetExtraFields` method on a params struct while reading Go code that calls Claude. Never seen it before. Does it do something `option.WithJSONSet()` can't, like adding URL parameters?*

It doesn't cover URL parameters. In the Anthropic Go SDK, `SetExtraFields` is a second way to put an undocumented parameter into the JSON request body. The first way is the request option `option.WithJSONSet()`. The visible difference is where you write the code: `SetExtraFields` is called on the params struct, while `option.WithJSONSet()` is supplied as an option, for instance as an extra argument to the request call.

Both target the body of the Claude API request. When the undocumented parameter belongs in the query string, the option to use is `option.WithQuery()`.